**`workflow_run.status_idle` when a session reaches its budget**

`workflow_run.status_idle` is the event that Claude Managed Agents (beta) emits for workflow runs when their session hits its budget, the hard spend ceiling set at session creation. It goes to each open run that is not already idle. It comes in addition to the thread, usage and session events that report the pause with the stop reason `budget_reached`.